**Q: How does the Slack × Claude Managed Agents quickstart tell its own sessions from forged ones, and why sign more than the channel and thread?**

A: At kickoff, `src/agent.ts` stores `slack_route_sig` in the session metadata. It is an HMAC over the session ID, channel and thread, keyed by a secret derived from `SLACK_SIGNING_SECRET`, which never leaves the bridge. Before posting anything to Slack, `src/managed-agents-webhook.ts` recomputes the signature and compares it in constant time. The session ID is included deliberately. The people who can forge metadata can also read it, so a signature covering the route alone could be copied onto another session. These files are in `managed-agents/slack` of Anthropic's claude-quickstarts repository.